Configuring upfront type checks once, at the point where the client is created, spares a Java developer from requesting them call by call. The Anthropic Java SDK allows this through the client builder, so every method call then validates Claude API responses by default. The alternatives work one call at a time: chaining `validate()` on a response, or passing `RequestOptions`. The client-wide version is the builder call `responseValidation(true)`.

```java
AnthropicClient client = AnthropicOkHttpClient.builder().fromEnv().responseValidation(true).build();
```